**When do I actually write an MCP SEP, and is a text proposal enough?**

Write the Specification Enhancement Proposal (SEP) once the Model Context Protocol (MCP) working group covering your area has reached consensus, and make it one that the group wants to sponsor. Until some group agrees to sponsor it, your work in progress lives in a draft pull request.

Text alone falls short: include a prototype that meets MCP's Prototype Requirements. It is also worth asking whether the idea could ship as an extension, which authors are encouraged to consider where the shape of the idea allows it. The SEP pull request must link to the working group discussion.